"No image support" is the first limitation that the Zoom plugin's RTMS AI integration guide lists for free models on OpenRouter (Gemma, Qwen, DeepSeek). The guide states the impact as "Can't analyze screen shares". It suggests two ways around the problem: use a paid model, or skip image analysis. The guide is part of the partner-built Zoom plugin for Claude in the anthropics/knowledge-work-plugins repository.